A Claude workspace's **Encryption key** setting has a precondition: the workspace must retain data. The setting belongs to customer-managed encryption keys (CMEK), and workspaces that don't retain data lack it entirely. To get the setting for a particular workspace, choose **Standard data retention** for that workspace first. The condition applies to each workspace separately, so check the retention option of the one that should receive the key.